# Decision guide: which MCP authentication problem do you have in Claude Code?

Hosted Model Context Protocol (MCP) servers authenticate in one of two ways: an OAuth sign-in through your browser, or a static token sent in a header. Match your symptom in Claude Code to one of the cases below.

**The status is `! Needs authentication`.** The server wants a token that you haven't configured. For an OAuth service such as Sentry, run `/mcp`, select the server, and choose `Authenticate`.

**The status is `Failed to connect` or `Connection error`, and you did configure a token.** These statuses generally mean that the server didn't start or the URL didn't respond, but an HTTP server that rejects the value in `headers.Authorization` can produce them too. If you pasted the token, run `claude mcp list` and read its warnings. Claude Code flags config values with hidden whitespace at the start or end, a common reason that pasted tokens fail.

**You can't tell whether authentication is the issue.** Run `curl -I` on the server's URL (`curl.exe` in PowerShell) and read the result:

* A `401` or `403` shows a running server that requires authentication. Use the browser sign-in, or add `--header "Authorization: Bearer <token>"` to the `claude mcp add` command for a server that takes a token, as GitHub's does.
* A `404` or `405` also shows a running server, since many MCP endpoints answer only POST requests.
* Silence points to the URL or your network.

**The OAuth sign-in failed.** Open `/mcp`, select the server, and choose `Authenticate` a second time.

**No browser window opened.** Copy the URL shown in the terminal and open it yourself.